The `dsar-response` skill in the privacy-legal plugin of Anthropic's claude-for-legal repository includes a check for B2B processors. For such a company, the "data subject" behind a Data Subject Access Request (DSAR) is usually an end user of its customer. The skill therefore says to check whether the request actually belongs to the customer to handle. It adds that many processor data processing agreements (DPAs) say to "forward DSARs to the controller."